`StopReason.REFUSAL` is the stop reason that marks a refused request in the Claude Java SDK. The check compares `stopReason()` with `Optional.of(StopReason.REFUSAL)`. In that case the response includes structured `stopDetails()`, which is an `Optional`. Its `category()` and `explanation()` methods return `Optional` values as well, so each level is read with `.ifPresent(...)`.

```java
if (response.stopReason().equals(Optional.of(StopReason.REFUSAL))) {
    response.stopDetails().ifPresent(details -> {
        details.category().ifPresent(c -> System.out.println("Category: " + c));
        details.explanation().ifPresent(x -> System.out.println("Explanation: " + x));
    });
}
```